**What happens when the example Zoom socket opens**

Three pieces of setup run as soon as the socket reports `open`:

```javascript
this.reconnectAttempts = 0;
this.startPing();
this.scheduleTokenRefresh();
```

The first resets the count of reconnect attempts, the second begins the keep-alive pings, and the third plans the next token refresh. Reaching that point takes two earlier steps: obtaining an access token, and opening `wss://ws.zoom.us/ws?subscriptionId=...&access_token=...` with it. The whole sequence is the `connect()` method of `ZoomWebSocketClient`, the complete example that the Zoom plugin's websockets skill provides in Anthropic's knowledge-work-plugins repository.